The production deployment server should verify the change ticket on its own, even when a Claude Code release-gate hook already checks it. Consider managed settings that permit servers by URL:

```json
"allowedMcpServers": [
  { "serverUrl": "https://deploy.example.com/*" }
]
```

Any server matching that pattern is accepted regardless of what it is called. Someone could add one labeled `deploy-dev` that actually points at production, and a hook that allows dev releases would let the call through. The weak point is the MCP server name, which the person adding the server picks.